**Prompt cache stopped matching after we changed our thinking setup on the Claude API. Related?**

It can be, because thinking and prompt caching interact: certain changes invalidate the prompt cache while thinking is in use. Check two things.

First, compare the thinking settings across requests. Keep them the same so that the cache keeps matching.

Second, see whether you turned on thinking block clearing, which removes thinking blocks from earlier turns. The cache misses from the first cleared block, and Claude loses that reasoning.

A cache that matches saves money here. Prompt caching bills earlier turns, thinking included, at the cache read rate, and that rate differs by Claude model.